**Q: Is the code in anthropics/anthropic-sdk-csharp written by hand, or does a tool produce it?**

Both. The anthropics/anthropic-sdk-csharp repository holds the official C#/.NET SDK for the Claude API, and much of it is generated from the OpenAPI spec, the machine-readable description of the API. On top of that generated base sit layers that people write by hand: helpers, adapters, credentials and platform clients. The repository's CLAUDE.md, which gives context to human and AI contributors, opens with this split. A contributor reading the codebase should expect to meet generated code and hand-written code side by side within the same SDK.